# Worked example: reviewing a stacked branch with Claude Code 2.1.347

A developer on a paid Claude plan keeps a stack of branches in Graphite and works in the terminal with Anthropic's Claude Code 2.1.347.

**Step 1: review one branch.** She runs the review command with no target:

```
/code-review
```

Since 2.1.347, this reviews only the current branch of a Graphite or git-town stack.

**Step 2: review everything.** To cover the whole stack, she names a target:

```
/code-review origin/main...HEAD plus uncommitted changes
```

**Step 3: read the findings.** Findings about security, or about her `REVIEW.md` file, carry a label. She sees no "Important" label anywhere, because the release removed it: any finding with no label is important.

**Step 4: handle a blocked command.** While Claude works on a fix, auto mode, the permission mode that checks actions itself, blocks a command, and Claude stops without it. Version 2.1.347 added a prompt for this moment that lets her allow the action. She can press `ctrl+x o` to allow the command once or `ctrl+x y` to allow it always, and she picks the first.

**Step 5: test a change to `REVIEW.md`.** She has edited that file and wants to know whether the edit helps, so she runs:

```
/eval-builder
```

The command, also new in 2.1.347, tests `/code-review` on her past pull requests. It is in beta, on paid Claude plans.